Reusing an already configured client for an endpoint outside the documented Claude API is possible in Go. The Anthropic Go SDK is typed around documented endpoints, but its client also exposes one method per HTTP verb for everything else. Settings attached to the client as `RequestOptions`, such as its retry behavior, keep working on those calls, so they don't need to be rebuilt. The methods to look for are `client.Post`, `client.Get` and their counterparts for other verbs.

```go
var params map[string]any
var result *http.Response

if err := client.Post(context.Background(), "/unspecified", params, &result); err != nil {
	fmt.Println(err)
}
```